**If-then reference card for EFS workspaces**

This card applies to Enterprise Frontier Safeguards (EFS, in beta) on Claude Platform on AWS. ZDR stands for Zero Data Retention.

**If you already have workspaces,** create a new one for EFS anyway, on the Workspaces page (https://platform.claude.com/settings/workspaces). The Default Workspace can't be used.

**If only part of your traffic should use EFS,** split it across workspaces. EFS covers all requests to all models in a workspace where it is on.

**If your organization has no Legacy ZDR arrangement,** create the workspace first and leave the **Enterprise Frontier Safeguards** card unselected, since the card needs a bucket you add afterward. Hold all requests until EFS is on.

**If your organization has a Legacy ZDR arrangement,** reverse that order. Add the bucket, confirm it passes **Test setup**, and then create the workspace, selecting the card and choosing your bucket under both storage settings.

**If you hoped to reuse a workspace on Legacy ZDR,** you can't select the card for it in the Claude Console.

**If you are on the Legacy ZDR path and want your own key,** create and register it once the workspace exists, attach it on that workspace's Data retention page, and go on to check your setup.

**If Legacy ZDR workspace creation stalls, or the card or bucket can't be selected,** contact your Anthropic account team.

**If a workload contains protected health information (PHI),** keep it out of EFS workspaces. EFS isn't HIPAA-eligible and your Business Associate Agreement (BAA) doesn't cover it. Use a separate organization with HIPAA readiness on. That needs a BAA with Anthropic, which rules out EFS on two other platforms.